**Q: First time using Zoom RTMS. I'm connected, but I'm not getting any audio at all. Where do I look?**

Check three things. The RTMS troubleshooting guide in the partner-built Zoom Plugin for Claude traces missing audio data to a wrong `media_type` in the handshake, no participants speaking, or audio not being enabled in the meeting.

Start with `media_type`, the bitmask that selects which media you request, and verify that it includes AUDIO (1):

```javascript
media_type: 1  // Just audio
media_type: 9  // Audio + Transcript
media_type: 32 // All media
```

If that value is right, wait for a participant to speak. Then check the meeting's audio settings.